**Staying under 4 breakpoints when resending a conversation**

Marking a block for caching on each turn leaves your local copy of a conversation with many `cache_control` markers. During a Claude API message thread (beta header `message-threads-2026-08-12`), markers on already stored messages don't count toward the maximum of 4 per request. Sending the whole history again puts them all in one request. So strip them from older messages, leaving a single one on the final block, whenever you resend everything in a new create request, the step known as a replay.